**Q: The `X-Api-Key` line I put in `ANTHROPIC_CUSTOM_HEADERS` vanishes whenever I name a profile on the `ant` command line. Bug?**

That is intended behavior in the latest version of `ant`, the Claude Platform CLI. Take a command such as this one:

```bash
ant --profile other-ws models list
```

As long as no key or token is piped to the command, an API request made with `--profile` drops any `Authorization` or `X-Api-Key` line found in `ANTHROPIC_CUSTOM_HEADERS`. The flag also makes the request ignore `ANTHROPIC_API_KEY` and `ANTHROPIC_AUTH_TOKEN`, which would otherwise outrank the active profile. That is why `--profile` is the way to use a profile while either of those variables is set.